**How to Run the law-student Plugin's Setup for the First Time**

These steps follow a fresh install of the law-student plugin from Anthropic's claude-for-legal repository.

1. Start the interview with this command:

```
/law-student:cold-start-interview
```

The skill is also meant for moments when a user says "set up" or "get started", and for re-probing connectors. Its argument hint is `[--redo] [--check-integrations]`, and both flags are optional.

2. Answer the install scope question if it appears. When the working directory is inside a project instead of the home directory, the skill warns once that the plugin may be project-scoped and able to read only files in that directory. You either continue and move your files into the folder, or pause and reinstall user-scoped as QUICKSTART.md describes. In the home directory the check is skipped silently.

3. Confirm or supply the company details. The skill looks for `~/.claude/plugins/config/claude-for-legal/company-profile.md`. If the file exists and you confirm its one-line summary, the company questions are skipped. Otherwise the skill asks them and writes the file from `references/company-profile-template.md`, so that other legal plugins can read it and skip those questions.

4. Answer the interview questions. Before writing anything, Claude is instructed to re-read your answers for contradictions, drifted specifics and gaps worth naming.

5. Review the result. The skill writes your practice profile to `~/.claude/plugins/config/claude-for-legal/law-student/CLAUDE.md`, creating parent directories as needed. The scaffold is the template at `${CLAUDE_PLUGIN_ROOT}/CLAUDE.md`, and the file includes `## Who's using this` and `## Available integrations`. The skill then has Claude ask, "Here's what I captured — anything wrong?"